**Contextual Embeddings run at ingestion time**

Contextual Embeddings add a Claude-written description to each document chunk before the chunk is embedded for search. According to the Claude Cookbook contextual retrieval guide (September 13, 2024), that contextualization is done once, at ingestion time, while the vector database is being built. It is not repeated on every query, so it is a one-time cost. The guide contrasts this with techniques like HyDE (hypothetical document embeddings), which add latency to each search.